**Confidence level and estimated severity on each finding**

Confidence level and estimated severity are the two labels that the recommended code-review prompt asks Claude Sonnet 5 to attach to every finding. The instruction closes the prompt:

```text
For each finding, include your confidence level and an estimated severity so a downstream filter can rank them.
```

A downstream filter is a later step that processes the review output. With both labels present, that step can rank the findings, so Claude Sonnet 5 does not need to drop the ones it doubts.